**How do I tell Claude once who I am and how to talk to me, so it applies to all my chats?**

Use Instructions for Claude, which you'll find in Settings. It is a short note that Claude keeps in mind in every conversation. Good things to put in it are who you are, what Claude should assume and how it should talk to you. You set it one time and it applies everywhere. That reach separates it from a Project, which holds files and instructions for a single ongoing piece of work and informs the conversations inside that Project.